A lost token and a leaked token call for different recoveries in Claude Platform Linked billing (beta). After a leak, the order matters: first unlink the customer, then link them. After losing a refresh token, you simply link the customer again. The same relink is needed when a used refresh token was resent over 30 seconds after its first use and ended the connection, and ahead of the refresh token's expiry, at most 1 year from the code exchange.